Why did a lower spend per attempt fail to make solved tasks cheaper in Anthropic's coding runs on the Claude API? The saving came from truncation. A large share of attempts hit a tight output cap, few of them ended in a solve, and solves dropped by the same proportion as spending. Dividing total cost by solved tasks showed no gain. The cap in question was `max_tokens`, which for this reason should be kept as a safety backstop and left out of cost tuning.